Summarizing a PDF or extracting its text does not call for the PDF Viewer plugin's live viewer, which is meant for interactive, visual workflows. For those requests Claude is directed to apply its native Read tool to the PDF's path and leave the viewer closed. This guidance appears in the instructions for `/pdf-viewer:open`, the command that opens PDFs in the plugin, which Anthropic keeps in the anthropics/knowledge-work-plugins repository on GitHub.